**Do I have to upload SPIRE's public keys to Anthropic myself? I'd like Anthropic to just look them up.**

No upload is needed if your SPIRE OIDC Discovery Provider, the helper that publishes a trust domain's discovery document and JSON Web Key Set (JWKS), has a public URL. Register that URL as a federation issuer in `discovery` mode:

```json
{
  "name": "spire-prod",
  "issuer_url": "https://oidc-discovery.prod.example.com",
  "jwks": { "type": "discovery" }
}
```

From there the lookup takes two steps. Anthropic first fetches `/.well-known/openid-configuration` from the issuer URL. It then follows the `jwks_uri` in that document to retrieve the trust domain's signing keys, which it uses to validate the JWT-SVIDs (SPIFFE identity tokens) that your workloads present when they authenticate to the Claude API.